# DomusAI and the Document Processing Engine Compared

The private markets fund administrator Alter Domus built two capabilities with Claude. DomusAI serves the questions that people ask, and a document processing engine serves the financial documents that arrive. The figures below are those reported in Anthropic's customer case study on Alter Domus.

| | DomusAI | Document processing engine |
|---|---|---|
| What it is | An internal AI assistant available to every employee | A Claude-powered engine for incoming financial documents |
| What it works on | The company's trusted knowledge and employees' own documents | Capital account statements, capital calls, distribution notices and valuations, among others |
| What it does | Searches knowledge, drafts and reviews documents, and answers policy, reconciliation and process questions inside the platform's guardrails | Reads and classifies each document and extracts the fields the business needs |
| How it is adapted | Teams build and share specialist assistants for their own processes | A Blueprint for each document type defines what to extract and how to validate it |
| Reported scale | 95% of employees reached, 51% of them daily | More than 132,345 documents a month, 74% with no human touch |

The engine's output goes to systems. Checks run during processing, validated data moves straight into operational systems, and specialists review the remaining documents, which are the exceptions, discrepancies and complex terms.

DomusAI grows through what teams add to it. They had built 1,575 specialist assistants at the time of the case study. One accounting team, for instance, built a review agent to run a "Look-up" process across 4,000 GAAP statements, which saved approximately 5,000 hours, or 625 working days.